**I ran Anthropic's orchestration mode example and bash only saw a tiny `sample.py`, not my code. Did I miss a project path setting?**

That symptom matches the `DOC_TEST_MODE` environment variable being set. In that mode, the Python version of this Claude API example gives bash a small throwaway fixture directory, which holds `sample.py` and is removed on exit. Leave the variable unset when you run the example yourself.

Without it, the working directory is wherever you launched the program:

```python
WORK_DIR = os.getcwd()
```

Aiming the example at a project therefore means starting it from that project's directory. Commands run there unsandboxed, with the permissions of the launching process, so they can read and change whatever that process can.